**Q: I assumed that using my own encryption key with Claude means uploading the key to Anthropic, or else shipping my data out to my cloud to be encrypted. Which one is it?**

Neither happens. With Anthropic's customer-managed encryption keys (CMEK), the items that travel between Anthropic and your cloud are data keys, the keys Anthropic uses to encrypt your stored data. Your key management service (KMS) wraps (encrypts) or unwraps those data keys on request.

Your own key stays inside the KMS the whole time, and Anthropic holds no copy of it. Your stored data isn't sent to the KMS either. So there is no key upload to Anthropic, and the KMS handles data keys without receiving the content they protect.